A freelance designer watches the log while new firmware goes onto her handheld, sees a connection warning during the erase and an error at the very end, and assumes the board is ruined. According to the m5-onboard skill in Anthropic's cwc-makers plugin, both messages can appear on a successful run. Flashing over native USB can intermittently print `Lost connection, retrying` mid-erase, and esptool recovers. The `watchdog-reset` teardown step that follows the write can also fail even though the flash itself worked. The skill's `flash.py` parses esptool's stdout and treats that specific failure pattern as non-fatal when `Hash of data verified` appeared in the output. If a reset is still needed, `onboard.py` falls back to `flash.native_reset()`, and after that to coaching the user through a manual RESET.